Rafael, a restaurant owner, already linked his Google account to Claude. Yet when his menu document opens beside the chat in Claude Desktop, he is asked to sign in to Google again, and he suspects something broke.

Nothing is wrong. Two pieces are involved in Claude's live editing of Google Docs, Sheets, and Slides. The connector lets Claude change the file, while the pane, the view next to the conversation, needs its own Google session to show it. Rafael should sign in with the same Google account he connected to Claude. On Claude on the web, the pane uses the Google account already signed in to the browser. If the pane's account differs from the connected one, Claude says so and offers to switch.